A developer is writing a reusable Terraform module that summarizes stored OAuth credentials. For the part about authenticating to the token endpoint, he drafts code that reads a method name and other values from inside each option, and then checks whether those fields exist.

They don't. In the Anthropic Terraform provider (public beta), the `anthropic_beta_vault_credential` data source reads a credential stored in a vault, and the relevant path is `auth.mcp_oauth.refresh.token_endpoint_auth`. It belongs to `refresh`, the refresh token configuration of a credential that supports token refresh. It has three read-only nested attributes: `client_secret_basic`, `client_secret_post` and `none`. Each of the three has no fields of its own.

```hcl
data.anthropic_beta_vault_credential.summary.auth.mcp_oauth.refresh.token_endpoint_auth.client_secret_post
```

A reference like this one ends at the nested attribute, because nothing lies below it. The OAuth client ID is one level up, at `auth.mcp_oauth.refresh.client_id`.